An engineering manager hears that one of her developers built a handy code-review add-on for Claude and keeps it in his own personal collection. She wants to read what is inside before recommending it to the team, and he is on leave.

An administrator at her Claude Enterprise organization can look it up with the List Plugins endpoint of the Claude API, `GET /v1/organizations/plugins`. Plugins in members' personal marketplaces are listed there with the same detail as the organization's own Plugins. To read the contents, the administrator downloads the Plugin's files through the version archive endpoint. Such downloads can be recorded on the Compliance API activity feed, so the administrator should expect that fetching a member's files may leave a record.

Both steps need Claude Enterprise: the Plugins API is unavailable to Claude Platform (Claude Console) organizations and to organizations with HIPAA readiness enabled.